**Claude said click (400, 300), but the button is at (800, 600) on my 4K display. Who's wrong?**

*I halve each 3840x2160 capture to 1920x1080 before returning it to the computer use tool.*

Neither is wrong; the two points are in different pixel spaces. Coordinates from the computer use tool refer to pixels in the full-display screenshots that Claude received, which in your case are the 1920x1080 versions. On that image, the button really is at (400, 300).

Your application has to keep the scale factor it used for resizing and apply it in reverse before acting. With a scale of 0.5, in Python:

```python
scale = 0.5
screen_x = 400 / scale  # 800.0
screen_y = 300 / scale  # 600.0
```

Without that conversion, clicks end up consistently offset in one direction.